**Design note: who can assume the EFS transcripts and review roles**

With Enterprise Frontier Safeguards (EFS) on Claude Platform, a customer-held Amazon S3 bucket is opened to Anthropic through IAM roles. Each role's trust policy decides who may assume it. For the transcripts and review roles, the `sts:AssumeRole` allow statement stacks several conditions, all of which must hold.

1. **Account and role name.** The caller is a role in AWS account 804820989669. Its name matches `anthropic-storage-broker-*` for the transcripts role, or `anthropic-review-broker-*` for the review role.
2. **No path.** An `ArnNotLike` condition on `role/*/*` shuts out roles that sit under a path.
3. **Organization.** `aws:PrincipalOrgID` equals Anthropic's AWS organization ID.
4. **External ID.** `sts:ExternalId` is `anthropic-efs:${OrganizationId}:${UserProfileId}` if a user profile ID was given, and `anthropic-efs:${OrganizationId}` if not.
5. **Source identity.** `sts:SourceIdentity` is one of the values that the role lists. Anthropic uses this value to name a session's job. On the review role the values are `anthropic-efs-review-cases`, `anthropic-efs-review-responses` and `anthropic-efs-review-removal`, and AWS CloudTrail records the one used.

Removal sessions face a further check. A deny statement, `OnlyNamedRolesMayRemove`, replaces the wildcard match with exact names. On the review role it reads:

```yaml
- Sid: OnlyNamedRolesMayRemove
  Effect: Deny
  Principal: {"AWS": "*"}
  Action: sts:AssumeRole
  Condition:
    ArnNotEquals:
      aws:PrincipalArn: ["arn:aws:iam::804820989669:role/anthropic-review-broker-cases", "arn:aws:iam::804820989669:role/anthropic-review-broker-aws"]
    StringEquals:
      sts:SourceIdentity: anthropic-efs-review-removal
```

The transcripts role's version names a single role, `anthropic-storage-broker-transcripts`, as the only one that may use `anthropic-efs-transcripts-removal`.